**Q: A colleague told me Agent Skills was released as an open standard. Is that right, and when did Anthropic say so?**

Your colleague is right. Anthropic published Agent Skills as an open standard, and the stated purpose was cross-platform portability. The announcement appears as an update dated December 18, 2025 at the top of Anthropic's article "Extending Claude's capabilities with skills and MCP servers," which reads: "We've published Agent Skills as an open standard for cross-platform portability." In that article, skills are described as what teaches Claude how to use external tools well, while the Model Context Protocol (MCP) is what connects Claude to those third-party tools in the first place.